**Common errors in a DCF build, according to the dcf-model skill**

The dcf-model skill in Anthropic's anthropics/financial-services repository guides Claude in building discounted cash flow (DCF) valuation models. It names four families of errors as among the most common and says to re-read them before starting any build.

The first family concerns the weighted average cost of capital (WACC). A model can mix book and market values in the capital structure, incorrectly use equity beta instead of asset (unlevered) beta, or apply the wrong tax rate to the cost of debt. It can also take an incorrect risk-free rate, where the skill requires the current 10-year Treasury, or fail to adjust for a net debt versus a net cash position.

Growth assumptions form the second family. Terminal growth greater than WACC creates infinite value. The remaining flaws are projection growth that is inconsistent with historical performance, ignored industry growth constraints, revenue growth not aligned with unit economics, and margin expansion without operational justification.

Third come terminal value mistakes: using the wrong growth method (perpetuity versus exit multiple), terminal margins inconsistent with steady-state assumptions, and the wrong discount period. A terminal value above 80% of enterprise value, the skill adds, suggests over-reliance on it.

The last family sits in the cash flow projection. Operating expenses may be based on gross profit instead of revenue, and the percentages for depreciation and amortization (D&A) and capital expenditure (CapEx) may be misaligned with the business model. Working capital changes can be calculated improperly, tax rates can be inconsistent between years, and net operating profit after tax (NOPAT) can be miscalculated.